Inside a throwaway VM, Chen has turned permission prompts off and assumes nothing will ever stop Claude. Then a delete of the working directory asks for approval in the terminal, and the same delete is refused in the Desktop app.

He is using Claude Code's `bypassPermissions` mode, meant for isolated containers and VMs only. A critical-path removal, such as `rm -rf` on `~` or the working directory, is an exception to what it runs freely. The defaults are:

* **Terminal**: asks for approval. On v2.1.281 and later the prompt can show a two-minute countdown, but a prompt from an in-process teammate or a subagent started in the background has none.
* **VS Code extension's chat panel and Desktop app**: denies the removal unless a `PermissionRequest` hook allows it.

To get that removal through in the Desktop app, Chen needs such a hook, or he can run the command in his shell.